`sc.read_10x_h5` and `sc.read_10x_mtx` are the scanpy functions that the PeakVI reference in the scvi-tools skill of Anthropic's Bio-Research plugin uses to load scATAC-seq data. Both read a 10x Genomics Cell Ranger ATAC peak-cell matrix, which usually comes in filtered_peak_bc_matrix format.

```python
import scanpy as sc

adata = sc.read_10x_h5("filtered_peak_bc_matrix.h5")

# Or from mtx format
adata = sc.read_10x_mtx("filtered_peak_bc_matrix/")
```

Data held in ArchR or Signac takes a different route. It is exported first, for example with ArchR's `saveArchRProject` in R or as Signac's peak matrix and metadata, and the exported files are then read in Python.